A procurement assistant collects quotes from supplier websites in the background and can also pay deposits. Its quote tool returns bare text such as "timed out". With async tools on the Claude Messages API, three things about this output need attention.

First, each output should repeat what identifies the work, errors included. In Anthropic's tutorial, `run_tests` output starts with the package name; here it would start with the supplier's name.

Second, real output can carry text from outside the developer's control, as a test log or a supplier's page does. It is to be treated as untrusted.

Third, a tool that takes a risky step, such as a payment or a deploy, calls for Anthropic's guidance on handling async tool output safely. The deposit tool falls in that group.